**A tutoring app's script is refused when it edits saved notes**

A language tutoring app keeps notes about each learner between lessons. A script in the agent's `limited` cloud sandbox calls the Claude API to add notes and remove old ones, and every attempt comes back 403.

The notes are memories held in memory stores, part of Claude Managed Agents (beta, header `managed-agents-2026-04-01`). From a `limited` cloud sandbox, Claude API calls fail with 403 when they create, update or delete memory stores or memories, archive a memory store, or redact a memory version. The result is identical for a key from the session's organization and a key from another organization. This error already applies and does not wait for December 14, 2026.

The developer moves those API calls out of the sandbox. The agent itself can still edit files under `/mnt/memory/`, where each store's access mode allows it.